Giving a cheaper driver model a stronger model to call on takes two additions in Python code for the Claude API: one more entry in the driver's tools list and one beta flag. The entry's `model` field selects the stronger model, and the choice of when to ask for help stays with the driver. Below, `TOOLS` holds the agent's existing tools and `OPUS` holds an Opus model ID. The entry of type `advisor_20260301`, together with the beta `advisor-tool-2026-03-01`, is the advisor tool.

```python
advisor = {"type": "advisor_20260301", "name": "advisor", "model": OPUS}
tools = TOOLS + [advisor]
betas = ["advisor-tool-2026-03-01"]
```